**A contractor left, but the spend still needs a home**

An IT administrator named Tobias removed a contractor through his company's identity provider mid-month. At month end, the contractor's Claude costs appear flagged as deleted, and Tobias wonders whether the account was erased and whether he can still match the spend.

In the Claude Enterprise per-user cost report (`GET /v1/organizations/analytics/user_cost_report`, a legacy endpoint that needs the `read:analytics` scope), `actor.deleted` covers two cases. It is true when the account has been deleted, and also when the user is no longer a member of the organization or its associated organizations, for example after membership removal or deprovisioning via the identity provider. In either case `actor.user_id` is still populated for reconciliation, so Tobias matches the row on that ID. If he wanted such rows omitted, he would send `exclude_deleted_users=true`. New integrations belong on `GET /v1/organizations/analytics/cost`.